Priya builds an internal tool that runs Claude Code inside her own application. Her app already gives Claude its own instructions for working in the browser, and she does not want Anthropic's built-in browser guidance sitting next to them. She still needs the browser tools themselves.

Claude Code has an environment variable for hosts like hers, which embed Claude Code and supply their own browser guidance: `CLAUDE_CODE_DISABLE_CFC_PROMPT`. With it set to `1`, the Claude in Chrome browser tools stay available, while the Chrome section of the system prompt and the `/claude-in-chrome` bundled skill are omitted.

```bash
export CLAUDE_CODE_DISABLE_CFC_PROMPT="1"
claude
```

The variable requires Claude Code v2.1.257 or later. In VS Code, the extension at v2.1.314 or later also leaves the Claude in Chrome instructions out of a session's messages when the variable is set.